**Q: Which trial features call for customizing the adverse events text in the clinical-trial-protocol skill's NIH/FDA template?**

Section 8.3 of the NIH/FDA protocol template in Anthropic's anthropics/healthcare repository says the adverse events content should be tailored to specific study characteristics. Among those it lists are a study that involves an investigational new drug or investigational device, one with washout from the participant's current medication regimen, and one that uses placebo in a population with a diagnosed disease. It also names studies that require selecting an appropriate toxicity grading scale, and studies conducted at multiple sites that will require centralized safety oversight. The list is introduced with "including but not limited to", so other features of a trial can call for tailoring as well.